Thirty days is the window for creating a Claude account after nonprofit approval, when the verified email address doesn't have one yet. Missing that window means submitting a new application. The rule leaves alone any team that already pays nonprofit pricing. It is the expiry condition on approval for Claude for nonprofits, Anthropic's nonprofit-priced Team and Enterprise offering.